**Q: My understanding is that the example code from `/new-sdk-app` is meant to actually run, with error handling, and isn't just placeholder text. Correct?**

Correct. The `/new-sdk-app` command in the Agent SDK Development Plugin (`agent-sdk-dev`, from the `anthropics/claude-plugins-official` repository) instructs Claude to ensure that all code examples are functional and include proper error handling. It adds a rule about style: the code should use modern syntax and patterns that are compatible with the latest Claude Agent SDK version.

Those standards cover the starter file that the command creates, which is `index.ts` or `src/index.ts` for TypeScript and `main.py` for Python, each with a basic query example.